"Optimize code performance quickly" is an article that Anthropic published on claude.com, dated October 6, 2025 and filed under the product Claude Code. Its subject is the shift from reactive profiling to proactive optimization: finding and fixing bottlenecks in a codebase before they slow down production. The article covers two ways of working with Claude on this, the Claude.ai web interface and the Claude Code terminal tool.